Customer service level agreements (SLAs) are unaffected by the new uptime method on the Claude status page, according to Anthropic. On December 11, 2026, the company announced that the page would calculate uptime from the share of requests that succeed in each five-minute window instead of from posted incidents, and it stated that customer SLAs don't change.